The job-post-builder skill in Anthropic's small-business plugin recommends that an interview guide have five parts, in this order: Role Summary, Interview Stage Map, Competency Question Bank, Scoring Rubric and Debrief Guide. The first reminds interviewers about the role, the second assigns interviewers and competencies to stages, the third holds the questions, the fourth defines the scores, and the fifth gives instructions for the discussion after the interviews.